**Where did the declined attempt's 535 tokens go?**

Take a sample Claude Messages API response in which `claude-opus-5-5` refused and another model answered. Its top-level usage reads 412 for `input_tokens` and 264 for `output_tokens`, which are the figures of the attempt typed `fallback_message`. The declined attempt, typed `message`, had 535 input tokens and 0 output tokens, and those numbers appear only in the per-attempt breakdown. With server-side fallback (beta), that breakdown is `usage.iterations`.